**Is zero matches good news?**

Not by itself. Preserved thinking, on Claude API models such as Sonnet 5.5 and later, invalidates reasoning whenever already-sent content changes, however the code that changes it is worded. Pattern matching catches only phrasings it knows, so a harness can edit history and still produce no matches. Matches are equally unproven: each one has to be read, then verified by diffing consecutive requests or by checking what the API returns. For these reasons the regex pass, `prefix_diff.py --scan`, can be skipped, while reading the code by hand cannot.